**Which tools does Ceviche MCP expose?**

Ceviche MCP gives Claude five tools: `aggregate`, `describe`, `fetch`, `search` and `whoami`. These are the tools named on Ceviche's plugin listing in the Claude marketplace, and they are what Claude has available when it answers questions about a team's books in Ceviche, the finance operations platform for venture funds and fund administrators. All five are read-only, which means none of them lets Claude create, change, approve or pay anything. A CFO or finance lead asks questions in plain language, for example about spend by vendor or about bills waiting on approval.